# Worked example: error handling in the sample `code-standards` skill

`code-quality` is an invented plugin that illustrates a standard Claude Code plugin layout in the plugin-dev plugin's plugin-structure skill (repository anthropics/claude-plugins-official). Its `code-standards` skill lists five required error-handling practices: never swallow errors silently, always log errors with context, use specific error types, provide actionable error messages, and clean up resources in finally blocks. It then shows this JavaScript pattern:

```javascript
async function processData(data) {
  try {
    const result = await transform(data)
    return result
  } catch (error) {
    logger.error('Data processing failed', {
      data: sanitize(data),
      error: error.message,
      stack: error.stack
    })
    throw new DataProcessingError('Failed to process data', { cause: error })
  }
}
```

The awaited call to `transform(data)` sits inside try/catch. When it fails, the catch block both logs and throws, so the error is not swallowed. The call to `logger.error` supplies context in three parts: the input as `sanitize(data)`, the text in `error.message` and the trace in `error.stack`. The function then throws `DataProcessingError`, a specific error type, and `{ cause: error }` keeps the original error attached to the new one. The snippet has no finally block, so the rule on cleaning up resources appears only in the written list.

The same skill also names five security practices. External input must all be validated, data is sanitized before output, queries are parameterized, sensitive information is never logged, and dependencies are kept updated. Two of these, sanitizing before output and keeping sensitive information out of logs, fit the logging line above, where the data passes through `sanitize` before it reaches the logger.